**How many agents can actually work in parallel inside one Managed Agents workflow run?**

Up to 64 threads can be working at the same moment in a single run. In Claude Managed Agents, a workflow run (dynamic workflows are in beta) executes a program that an agent wrote, and its agents work in session threads that the server creates as the workflow needs them.

Reaching 64 makes the run hold off: it creates no further threads until one of the working ones finishes. Avoid building logic that depends on the exact value, because the API doesn't guarantee this number. It is a concurrency figure, separate from the 1,000 agents that a workflow can start over the run's whole life.